# The standing desk: Act 6 of the Research Desk workshop

The Research Desk is a hands-on workshop in the `research-desk` directory of Anthropic's anthropics/cwc-workshops repository. It uses Claude Managed Agents to build an equity research desk that reads SEC filings. Most of its acts begin with numbered `TODO(workshop-N)` stubs for participants to fill in, but the sixth and final act, "The standing desk", has none. Participants open **Deployments → Create weekly memo** in the web console and click **Run now**.

Deployments is a research-preview surface. The request that creates the weekly memo lives in `src/lib/preview.ts`, and when deployments return 4xx errors the workshop's advice is to check the request shape in that file against the current docs.

A memo run does three things. It checks the watchlist for filings that are newer than the desk's notes, it refreshes the memory store for anything new, and it writes a weekly memo to `/memos/`. The memory store is the desk's long-term knowledge, mounted into sessions as a filesystem. The finished memo can be read in the **Memory** tab, where the **History** view lists every note written by every analyst across every run.

The memo agent gathers its material differently from the head of research, the agent that participants chat with. The head calls a custom tool, `dispatch_analysts`, and the orchestrator in the app's server answers that call by running one analyst session per ticker. Scheduled runs have no orchestrator answering custom tools. For that reason the memo agent does not dispatch analysts and works directly from memory and from EDGAR, the SEC system that supplies the filings.